DAU, WAU and MAU (daily, weekly and monthly active users) suit different products, according to the metrics-review skill in Anthropic's product-management plugin. DAU fits daily-use products such as messaging and email. WAU fits weekly-use products such as project management. MAU fits products used less frequently, for which the skill's examples are tax software and travel booking.